A university registrar's assistant wants to set up the whole semester's office-hours meetings in one afternoon, 250 of them, all hosted by the same department Zoom user. The script runs slowly and politely, yet it stops after a hundred.

Slowing down further will not help, because this is a daily cap per user. According to the rate-limits reference in the Zoom Plugin, a partner-built Claude plugin in Anthropic's knowledge-work-plugins repository, Zoom limits meeting and webinar create and update operations to 100 per day per user. The limit applies across all Meeting/Webinar IDs hosted by that user, so spreading the work over different meetings does not avoid it. It resets at 00:00 UTC.

With one host, the assistant needs to spread the 250 creations over three days, starting each batch after 00:00 UTC, and remember that any updates to that host's meetings also count toward the 100.